Two opposite mistakes are possible when an agent forecasts product demand. Delegating to a subagent that was not needed wastes turns, and failing to delegate when one was needed yields a bad number. That reasoning is why the `forecasting` skill in the StockPilot workshop (anthropics/cwc-workshops) does not prescribe a single method. It names two routes, Path A for computing the forecast by code execution and Path B for spawning a forecaster subagent, and lists the conditions under which each applies.